**Q: What should the press handler look like for a Claude Code mod button that bumps a counter used by several sessions and shows the new number?**

Re-read `$.store` (saved values, shared by local sessions running your mod), save the new count, then write it to `$.state` (reactive per-session values) so the drawing refreshes. In JavaScript:

```javascript
import { atom, update } from 'claude-code'

const count = atom({ plugin: 'hello-tabs', key: 'count' }, 0)

// In the Button
onPress: async () => {
  const saved = Number((await $.store.get('count')) ?? 0)
  await $.store.set('count', saved + 1)
  await update($, count, () => saved + 1)
}
```

`atom` names a `$.state` value and its default; declare it in your type declaration file. A `ui.render` hook that reads `count` redraws after `update`. A write from another session between the `get` and `set` is still lost.